# How to remove a service account from a workspace with the Claude API

The Claude API operation for taking a service account out of a workspace is Delete Service Account Workspace Member, one of the beta organization endpoints. Its route is `DELETE /v1/organizations/workspaces/{workspace_id}/service_accounts/{service_account_id}`.

**1. Get the right credential.** The endpoint requires an OAuth access token that carries the `org:admin` scope. There are two ways to obtain one: log in with the command below, or use a workload identity federation (WIF) rule. An Admin API key is not accepted here.

```bash
ant auth login --scope org:admin
```

**2. Collect the two IDs.** Both are strings, and both go in the URL path. `workspace_id` is the ID of the workspace, and `service_account_id` is the ID of the service account to remove from it.

**3. Send the request.**

```bash
curl https://api.anthropic.com/v1/organizations/workspaces/$WORKSPACE_ID/service_accounts/$SERVICE_ACCOUNT_ID \
    -X DELETE \
    -H 'anthropic-version: 2026-10-21' \
    -H "Authorization: Bearer $ANTHROPIC_API_KEY"
```

The credential travels as a bearer token in the `Authorization` header. The variable name `ANTHROPIC_API_KEY` can mislead: for this call it has to hold the `org:admin` OAuth access token from step 1.

**4. Adjust the optional headers if needed.** The endpoint accepts two of them. `anthropic-version` is a string, set to `2026-10-21` in the command above. `anthropic-beta` is an array of AnthropicBeta values, and the command above omits it.

Before running the command against the default workspace, note that a 200 there does not mean the service account is gone. Deleting its implicit membership is a no-op, and deleting an explicit membership row returns it to the implicit `workspace_user` membership.